Three Claude Enterprise features were in beta in Anthropic's December 9, 2026 announcement, with availability varying by organization. They were file checks through inference hooks, sensitivity label IDs on uploads in the Compliance API, and connector visibility in the Admin API and Compliance API. General availability, by contrast, had been reached by label blocking for Microsoft Purview sensitivity labels.